The system prompt for Claude Sonnet 5 is published by Anthropic at https://platform.claude.com/docs/en/release-notes/system-prompts/claude-sonnet-5, a location within the release notes of the Claude Platform docs. The text given there is the prompt that Claude Sonnet 5 uses on claude.ai and in the Claude apps. Anyone can consult that page to see which system prompt the model runs with on those surfaces.